**Claude Code offers next prompts less often after many go unused**

Leaving a long run of suggested next prompts unused causes Claude Code to show them less frequently. To get the normal rate back, use one (`Tab` or `Right arrow` places it in the prompt input, and `Enter` submits it), or give the environment variable `CLAUDE_CODE_ENABLE_PROMPT_SUGGESTION` the value `true`. The notice that signals this reduced rate reads `Showing fewer prompt suggestions · use one to bring them back`.